A pull request lands for the cloud admin of a ski-resort booking assistant: let Anthropic past the company rule that blocks outside AWS identities. The developers are enabling customer-owned storage, part of Enterprise Frontier Safeguards (EFS, in beta) on Claude Platform, and the rule is a resource control policy (RCP).

The change is one `aws:PrincipalAccount` line beside the organization ID:

```json
{
  "Sid": "EnforceOrgIdentities",
  "Effect": "Deny",
  "Principal": "*",
  "Action": ["sts:*", "s3:*", "kms:*"],
  "Resource": "*",
  "Condition": {
    "StringNotEqualsIfExists": {
      "aws:PrincipalOrgID": "o-exampleorgid",
      "aws:PrincipalAccount": "804820989669"
    },
    "BoolIfExists": { "aws:PrincipalIsAWSService": "false" }
  }
}
```

When the statement already lists accounts under `aws:PrincipalAccount`, `804820989669` joins that list, and no second line is added.

The admin should know the scope. The line exempts every principal in Anthropic's account, for every action and resource that the statement covers. A narrower exception should be enough, but Anthropic has seen **Test setup** pass only with the account-wide one.